**Q: Lead, fast follow, monitor or ignore a market trend: how do I pick, according to the competitive-brief skill?**

Four factors decide it, according to the competitive-brief skill in Anthropic's product-management plugin: your competitive position, your customer base, your resources, and how fast the trend is moving. They apply to the skill's four response options, which are investing early to define the category (Lead), moving quickly once early signals of customer demand appear (Fast follow), tracking without investing yet (Monitor), and deciding the trend is irrelevant and documenting why (Ignore). Three of the factors describe your own company, and the fourth describes the pace of the trend.